**Seeing would-be deletions before they happen**

*We're about to point new workers at a memory store we've built up over months. Can I find out what they'd remove without removing anything?*

Yes. Construct the `EnvironmentWorker` for your self-hosted Claude Managed Agents (beta) environment with the log-only deletion mode. In Python:

```python
worker = EnvironmentWorker(
    client,
    environment_id=environment_id,
    environment_key=environment_key,
    workdir="/workspace",
    memory_sync_deletions="log_only",
)
```

In Go, set `MemorySyncDeletions` to `environments.MemorySyncDeletionsLogOnly`. The worker runs the same checks as the default `"enabled"` mode, but it only logs what it would have deleted from the store. Read those logs, and move to `"enabled"` once you trust what you see. Uploads and downloads continue as usual in this mode. The `ant` CLI worker can't do this, since it always uses the defaults.